**First day with Anthropic's Terraform provider, and I haven't set up any auth yet.** Where do I even begin? I was about to create an API key because that's what I know.

Begin with the resources rather than the credential. Work out which scope the resources in your configuration need, since that determines what the credential must be able to do. Then choose by who runs Terraform against the Claude API:

- For a pipeline or any other automation, use Workload Identity Federation, where the job exchanges its own identity token for an access token.
- For a person typing `terraform` commands at a terminal, use a profile created by `ant auth login`.

Other authentication methods exist for cases where neither federation nor a login is possible. Cloud platforms have their own provider blocks and credentials.